**Model routers and where to record requests**

A model router, like a gateway or proxy, sits between application code and the Claude API, and it can rewrite the system prompt, the tools or the message history after the code has assembled a request. Those three parts are what a `thinking` block's `signature` records on models with preserved thinking, for example Claude Mythos 5.2 and Claude Haiku 5.5. When diagnosing lost reasoning in a deployment with such a layer, record each request as it leaves the layer.